What an educator submits to Claude stays theirs, what Claude returns is owned by them, and neither is used to train Anthropic's models. The educator who opened the account can view or remove the submitted data whenever they choose, while Anthropic processes it solely on instruction in order to run the Claude service. The K-12 privacy terms of Claude for Teachers name these two roles: the account creator is the "Controller" and Anthropic is the "Processor."